# How to declare Agent Skills support on an MCP server

These steps follow SEP-2640 (Skills Extension, created 2026-04-23, status Final), which lets a Model Context Protocol server publish Agent Skills, meaning directories of workflow instructions that each contain a `SKILL.md`. Check the current MCP specification for changes made after finalization.

**1. Add the extension to your capabilities.** Support is announced through SEP-2133 extension negotiation, under the `extensions` field:

```json
{
  "capabilities": {
    "extensions": {
      "io.modelcontextprotocol/skills": {
        "directoryRead": true
      }
    }
  }
}
```

An empty object as the value is also valid, and it means that the server supports the extension with no optional features.

**2. Declare `resources` as well.** The snippet shows only the extension entry. A server that declares the skills extension MUST also declare the `resources` capability.

**3. Decide on `directoryRead`.** This boolean is the extension's only setting, and it defaults to `false`. Set it to `true` when your server implements `resources/directory/read`, the optional method that lists a directory's direct children. Until you do, clients are forbidden to call that method on your server.

**4. Implement both mandatory methods.** The declaration is a commitment to `skills/list`, which enumerates skills, and to `skills/get`, which returns a single skill's entry. Callers of `skills/get` must pass the URI of the skill's `SKILL.md` in `params.uri`, such as `skill://pdf-processing/SKILL.md`.

**5. Reject URIs that name no skill.** If the requested URI does not identify a skill that you serve, you MUST respond with error `-32602` (Invalid params). The `resources/read` method already uses this code for unknown resources.